Six operations, five path templates and two tags make up the whole inventory of endpoints under the `/qm/` prefix. The split is even: Evaluations has three operations and Interactions has three. There is one fewer path than operation because `/qm/interactions` accepts both GET and POST. These figures describe the Zoom Quality Management API as tallied in the `quality-management.md` reference of the Zoom plugin in Anthropic's knowledge-work-plugins GitHub repository.